An Owner of a Claude Enterprise organization who has clicked "Export logs" and sees nothing in the inbox yet may simply need to wait: aggregating the audit logs can hold up delivery. The export arrives as a download link sent by email to the Owner who triggered it. That link stays active for 24 hours, so the Owner should download the audit log file promptly.